In the Claude plugin marketplace, a developer tier of Verified marks plugins that come from developers whose identity Anthropic has verified. One plugin with this tier comes from roselabs. It hands Claude a document's text with personal information replaced by placeholders and restores that information in Claude's answer, all on the user's computer. Roselabs publishes it under the name Deid.